**Why won't a busy Managed Agents thread archive?**

An archive request against an agent that is mid-task does not succeed, because Claude Managed Agents (beta) archives a session thread only when it is idle. Stop the work first by sending an interrupt aimed at that one thread, and archive afterward. The interrupt can be skipped for a thread paused on `requires_action`, which already counts as `idle`. Keep `session_thread_id` in the event: without it, `user.interrupt` hits every non-archived thread in the session, the primary included. In the Python SDK:

```python
interrupt = {"type": "user.interrupt", "session_thread_id": thread.id}
client.beta.sessions.events.send(session.id, events=[interrupt])
client.beta.sessions.threads.archive(thread.id, session_id=session.id)
```